**Claude wrote it, but nothing loaded and nothing asked**

Agnes runs developer support, and an engineer reports that Claude wrote a Claude Code customization that never appeared. No question about loading it showed up either.

The customization is a mod, a plugin whose code runs on events (Claude Code v2.1.287 or later). A mod Claude writes doesn't load, and Claude Code doesn't ask to load it, in these cases:

* **Nobody can approve it**: the session is in `dontAsk` mode, or it is the `claude -p` run that writes the mod, in a mode that asks first.
* **The workspace isn't trusted**: in an interactive session, the directory's trust prompt hasn't been accepted.
* **Mods are disabled**: the session started with `--safe-mode` or `--bare`, `disableAllHooks` is set, or the organization's managed settings block it.

Agnes checks the engineer's setup against each case.